**`client.beta.sessions.events.send` with a `user.message` (Python)**

`client.beta.sessions.events.send` is the Python SDK method that delivers events to a Claude Managed Agents session (beta). It takes the session ID and an `events` list. When the list contains an event of type `user.message`, the agent starts working, or continues if the session already has work behind it. The instruction goes in a `content` list as a text block.

```python
client.beta.sessions.events.send(
    session.id,
    events=[
        {
            "type": "user.message",
            "content": [
                {
                    "type": "text",
                    "text": "Analyze the performance of the sort function in utils.py",
                },
            ],
        },
    ],
)
```